A developer at a small furniture retailer runs an agent that compiles order reports every weekday. The warehouse is closing for a stocktake, and she wants to put that automated job on hold. Her first idea is to edit the agent's prompt so that it does nothing.

The Claude API has a direct call for this. In the Managed Agents beta, the Pause Deployment endpoint pauses a deployment, which is a configured instance of an agent set up to run autonomously. The request is:

```
POST /v1/deployments/{deployment_id}/pause
```

The one path parameter, `deployment_id`, is a string: the unique identifier of the deployment to pause. A deployment ID looks like `depl_011CZkZcDH3vPqd7xnEfwTai`, so she substitutes her own ID into the path and sends the POST.